Despite arriving in thinking blocks, progress updates on Claude Platform are not reasoning. They are brief notes that supported models, including Claude Opus 5.6 and Claude Fable 5.2, write between tool calls. A note covers two things: what Claude found, and what it does next. Its reader is the person who is watching the agent work. An app shows the notes through a Messages API display setting that is in beta: `thinking.display` set to `"updates"`, with the `thinking-display-updates-2026-08-18` beta.